**Which per-release changes apply to me, and where do I make them?**

*Question:* The upgrade guide for self-hosted Claude Managed Agents has several "From" lists of changes, one per version. I'm on an older release going to 0.20.0. I figured I'd read only my version's list and add the settings to my live config early. Correct?

**Answer:** Both ideas need adjusting. Begin with the first list, which covers the newest earlier release ("From 0.18.0"), and work back through each one. Stop after you finish the list for the release that you run today.

Unless an item says otherwise, make each change before the maintenance window, and edit only the new release's files. Leave the live configuration alone, because the old release doesn't start with a setting that it doesn't support.